**Q: We applied the unified HIPAA configuration and an Owner enabled cloud sessions, but people on our custom roles still can't use them. What did we miss?**

Custom roles need the matching permissions added. On a Claude Enterprise organization under the unified HIPAA configuration, open **Organization settings > Roles** and add the permissions to each custom role whose members should have the cloud features.

Remote Control takes two permissions together: the cloud sessions permission and the **Claude Code remote control** permission. A role with only one of them can't use Remote Control. Scheduled tasks are governed by a separate permission of their own, so add that one as well if those members should use them.